A junior developer finds the spacing between two blocks of a landing page wrong, though each style rule looks correct when read alone.

The frontend-design skill in anthropics/claude-plugins-official warns Claude about this kind of fault. When writing code, it should be careful in structuring CSS selector specificities, the ranking that decides which rule applies when several target the same element. The skill says it is easy to generate CSS classes that cancel each other out, and its example is a pair of selectors like these:

```css
.section
.cta
```

It adds that this can happen often with padding and margin between sections. For the developer, the place to look is any element matched by both selectors, checking whether each sets padding or margin and which rule ends up overriding the other.